Writing only the tool functions, and none of the code that shuttles requests and results between them and Claude, is the recommended starting point for a Messages API agent. Something else then has to call the API, spot tool use requests, run your functions and return their output until Claude makes no further tool calls. That component is the tool runner, a beta feature of the Claude SDKs. Skip it in favor of a manual loop when the agent requires human approval, custom logging or conditional execution, or uses async tools, which reply `status: "running"` to a slow call.